A team lead at a consulting firm has been looking through add-ons contributed by Claude users. She now wants two other things: add-ons that Anthropic itself looks after, and ones built around particular job roles.

The README of anthropics/claude-plugins-community, the deprecated GitHub repository of community-contributed plugins for Claude Cowork and Claude Code, names two related repositories that match her needs. The first, anthropics/claude-plugins-official, holds Anthropic-maintained plugins and is at github.com/anthropics/claude-plugins-official. The second, anthropics/knowledge-work-plugins, holds role-specific knowledge-work plugins and is at github.com/anthropics/knowledge-work-plugins. She can open the first for plugins that Anthropic maintains and the second for plugins aimed at specific roles.